An integration that needs to see organization events shortly after they happen, and also look up events from years ago, is working with two numbers: 1 minute and 6 years. One minute is the window within which a new event can be queried after it occurs. Six years is how long organization activity is retained. Both figures describe the Activity Feed, the part of Anthropic's Compliance API that logs resource events such as chat creation and project changes.